A security reviewer is told that the sandbox will decrypt an agent's HTTPS traffic and add credentials to it. Her question is whether another process on the machine could connect to that decrypted stream.

With `network.tlsTerminate`, Anthropic Sandbox Runtime (srt) opens nothing that another process could connect to: there is no per-tunnel listener and no per-tunnel socket file. The decrypted connection is handed to an HTTP server that never listens. Each request on it passes through `filterRequest` and the credential hooks, then goes upstream over a separate TLS connection whose certificate is verified. The decrypted traffic and the credentials injected into it stay inside the SRT process and leave it only re-encrypted, to that verified upstream.